Patent-landscape summaries at a hardware consultancy come from Claude Opus 5.6, and the lead engineer wants quick skims for some requests and deep analysis for others without swapping models. The firm has accounts on several clouds.

The effort parameter gives one model that range by trading thoroughness against token use. A Messages API request sets it in `output_config`, shown here as a Python argument:

```python
output_config={"effort": "medium"}
```

Platform choice matters for this model. Through the Messages API, effort on Claude Opus 5.6 is listed for Amazon Bedrock (bedrock-runtime), Claude Platform on AWS, Claude Models on Google Cloud (Anthropic managed), Claude Models on Google Cloud (Google managed) and Microsoft Foundry (hosted on Anthropic). Two offerings leave it out: the Messages API on Amazon Bedrock, which is listed separately from bedrock-runtime, and Microsoft Foundry (hosted on Azure). The engineer should deploy on one of the five.